**True or false: testing your grasp of Claude Admin API sensitive actions**

In a Claude Console organization, sensitive actions are the Admin API requests that need an access token by default, usually with the `org:admin` scope. Judge each statement before reading its answer.

**1. Every sensitive action uses `org:admin`.** False. Setting encryption keys or buckets for Claude Models on Google Cloud (Google managed) through `POST /v1/organizations/providers/google/projects/{project_number}/data_controls` does use it. The version for one user profile, `POST /v1/user_profiles/{user_profile_id}/providers/google/data_controls`, lives outside `/v1/organizations` and needs `user:developer` or `workspace:developer` instead.

**2. Turning the Compliance API on is sensitive, just like turning it off.** True. `POST /v1/organizations/compliance_settings` is sensitive in both directions. Replacing the IP allowlist with `POST /v1/organizations/ip_allowlist` belongs to the same group.

**3. Only deleting an OpenTelemetry destination is sensitive.** False. Adding one (`POST /v1/organizations/telemetry_destinations`) is sensitive, and so is changing or deleting it (`POST` or `DELETE /v1/organizations/telemetry_destinations/{destination_id}`). The same holds for adding or removing a workspace (`POST` or `DELETE /v1/organizations/telemetry_destinations/{destination_id}/workspaces/{workspace_id}`) and for testing (`POST /v1/organizations/telemetry_destinations/{destination_id}/test`).

**4. An API key can never manage admins.** False. It can invite, promote, change or remove an admin once an admin turns on the exception, **Allow API keys to perform sensitive actions**. Personal and service account keys additionally need their linked account to be an admin. The exception extends these powers to anyone who finds a leaked key.

**5. With the exception on, a Console Admin API key can add an OpenTelemetry destination.** False. That key belongs to no user or service account, so it can't add, change or delete destinations, change their workspaces, or send `data_controls` requests.